The n8n plugin for Claude manages n8n data tables, one of the resources in a user's n8n instance, with seven tools. Three act on whole tables by searching, creating and renaming them. Three act on columns by adding, deleting and renaming them. One adds rows.

```
search_data_tables
create_data_table
rename_data_table
add_data_table_column
delete_data_table_column
rename_data_table_column
add_data_table_rows
```